Sending an `anthropic-version` header, such as `anthropic-version: 2026-10-21`, becomes mandatory when a request for a plugin version's `.zip` archive carries no beta header. That rule applies to Download Plugin Version Archive in Anthropic's Plugins API, which serves Claude Enterprise organizations only. The beta header itself is optional on this endpoint; callers who do include it write it as `anthropic-beta: ce-plugins-2026-09-01`.